`poller()`, reached at `client.beta.environments.work.poller` in the Python SDK, is what a webhook-triggered self-hosted worker in Claude Managed Agents (beta) iterates to drain the work queue. Anthropic's sample passes the environment ID and environment key plus four settings, and collects each claimed item with `async for`:

```python
async for work in client.beta.environments.work.poller(
    environment_id=environment_id,
    environment_key=environment_key,
    block_ms=None,
    reclaim_older_than_ms=2000,
    drain=True,
    auto_stop=False,
):
    ...
```

Inside the loop, each `work` item goes to `handle_item()`.